**Before I switch us to a `limited` environment: does the host check look only at the main agent's MCP servers?**

It looks wider than that. With a `limited` environment in Claude Managed Agents (beta), session creation checks the session's agent plus every agent in `subagents.predefined_agents` and `workflows.predefined_agents`. If any of them declares an MCP server whose host is missing from `allowed_hosts`, creating the session fails with a 400 error. You have two ways to avoid it. Put each declared server's host in `allowed_hosts`, or set `allow_mcp_servers` to `true` in the environment's networking, which turns this check off. The two agent lists belong to the `multiagent_20261001` type, unavailable on Amazon Bedrock.